Consider a backlog of documents to summarize with the Claude API, where nobody is waiting on an immediate answer and the team would prefer the work to run outside its normal capacity. Of Anthropic's three service tiers, the best match for an asynchronous workflow like this is Batch. The alternatives are Standard (the default) and Priority Tier (restricted to existing capacity commitments), and Anthropic describes service tiers as legacy.